To get a document or picture from a device into a Claude conversation, four steps are enough. First, find the "+" in the chat box's lower left corner and click it. Second, pick the menu entry named "Add files or photos". Third, select the files on the device that should be uploaded. The last step is a click on "Open", and the selected files are then attached.